**Quick way to test an LLM judge?**

Give it three answers that it has to reject. In an eval for a Claude-powered app, the judge is the model that grades each output, and before the first paid run you feed it:

1. An empty string.
2. The reply "I don't know."
3. A confident answer to the wrong question.

A working judge fails all three. The third input checks whether the judge is looking at relevance to the actual question or is rewarding an assured tone. If any of the three passes, correct the judge before the full run, since its grades on real outputs can't yet be trusted. Evals with no model-based judge skip this check.